Dana runs the technical side of a regional newsroom, where an internal tool drafts headline options for editors on deadline. The tool asks Claude Opus 4.8 for its quicker responses, and she wants to keep that option after learning it is being withdrawn for this model. Her question is how much must be rewritten.

Only the model name changes. Anthropic's changelog announced on October 30, 2026 that fast mode, requested with `speed: "fast"`, ends for Claude Opus 4.8 on November 30, 2026, after which fast requests to that model return an error. To keep using fast mode, developers migrate to Opus 5.5.

Before:

```
model: "claude-opus-4-8"
speed: "fast"
```

After:

```
model: "claude-opus-5-5"
speed: "fast"
```

Dana replaces `claude-opus-4-8` with `claude-opus-5-5` and leaves `speed: "fast"` as it is.